# Troubleshooting MCP servers in Claude Code: blocked servers, extra prompts and slow first turns

MCP (Model Context Protocol) servers give Claude Code additional tools. Two October 2026 releases changed how Claude Code handles them. Run `claude --version` first, because each entry below depends on the installed version.

**Startup retries a server that the network proxy blocks.**
When a proxy refuses an MCP server, it answers with HTTP 403. Claude Code used to retry such a server three times. Version 2.1.290 (October 5, 2026) improved startup behind a proxy so that a server blocked with 403 was no longer retried three times.

**A re-authenticate prompt appears in the middle of a tool call.**
This is intended from 2.1.288 (October 2, 2026). That release added the prompt for the case where an MCP server asks for more OAuth scope while a tool call is running.

**A tool call does not continue after the server sends you to a URL.**
A URL prompt is a server's request that you open a page, for example to sign in. Some servers cannot report when you are done. For those servers, 2.1.288 changed the prompt to wait for "I'm done, continue" before the tool call goes on. Finish in the browser first, then choose that option.

**The first turn of a new cloud conversation waits on a server.**
Check whether it is a stdio MCP server and whether its config sets `alwaysLoad: false`. Since 2.1.288, a new conversation's first turn in a cloud session no longer waits for a stdio server with that setting. The improvement was reported for cloud sessions and for stdio servers only.